**The `file` parameter of Upload File**

`file` is the form-data body parameter that holds the upload in the Claude API's Upload File endpoint, `POST /v1/files`. Its format is binary, so the form part contains the contents of the file being uploaded. In curl, the part is added with the `-F` option, with an `@` sign placed before the local path:

```bash
-F 'file=@/path/to/file'
```

The text to the left of the equals sign is the parameter name and stays as `file`, while `/path/to/file` is a placeholder for the real location on disk.